The team behind a property management tool has services in several languages. They have been hand-building an HTTP header in each one to tell Anthropic which landlord a Claude request is for.

That header is `anthropic-user-profile-id`, and it carries the `uprof_` ID of a user profile, the Claude API record for one end customer. The SDKs and the `ant` CLI add it automatically once the matching option is set. In the Python SDK, with `profile_id` holding the landlord's stored ID:

```python
client = anthropic.Anthropic()

message = client.messages.create(
    model="claude-opus-5-6",
    max_tokens=1024,
    messages=[{"role": "user", "content": "Hello, Claude"}],
    user_profile_id=profile_id,
)
```

The option's spelling varies. Python uses `user_profile_id`, Java has `.userProfileId()`, PHP uses `userProfileID`, and both C# and Go use `UserProfileID`. The `ant` CLI takes the flag `--user-profile-id`. The team can replace its custom header code with these options.